A developer named Tomasz opens the PDF instructions in the research-agent demo of anthropics/claude-agent-sdk-demos, hoping to learn how to fill in a tax-style form and which JavaScript libraries to use. He finds neither in the main file and wonders where they went.

The `pdf` skill's SKILL.md holds only the essential operations. It shows Python libraries (pypdf for basic operations, pdfplumber for text and tables, reportlab for creating PDFs) and command-line tools such as pdftotext and qpdf. The rest sits in two companion files. Advanced features, JavaScript libraries and detailed examples are in reference.md. Form filling has its own file: the skill tells Claude to read forms.md and follow its instructions whenever it needs to fill out a PDF form.

Tomasz should therefore open reference.md for the JavaScript material and forms.md for the form.